**Running SSH sessions only from programs an administrator installed**

An administrator who wants Claude Desktop on 3P (third-party deployments) to stop uploading its programs to SSH hosts can place them there in advance. Claude's helper goes in `/usr/libexec/claude-desktop-ssh`, owned by root, along with Claude Code unless the host's launcher locates it. The app then takes them from nowhere else, and it turns away unprepared hosts as well as any host running macOS or Windows. Code run as the user is not stopped by this arrangement. The boolean that enables it, since version 6.6395.0, is `sshHostProgramsPreinstalled` ("Use preinstalled programs on SSH hosts").